The Zoom Chatbot API, which sends Team Chat messages as a bot, needs three credentials in addition to the Client ID and Client Secret. The Account ID is under App Credentials → Development, the Bot JID is under Features → Chatbot → Bot Credentials, and the Secret Token is under Features → Team Chat Subscriptions. All are in the app's Zoom Marketplace page, according to the Zoom plugin's `build-zoom-team-chat-app` skill in Anthropic's knowledge-work-plugins repository.